Anthropic's Haiku coding system prompt block targets a known gap in the beta advisor tool: with Claude Haiku 4.5 as executor (the model doing the work), an early consult with the stronger advisor model is reliably worth its cost on coding workloads. A close variant of the block lifted Haiku pass rates by roughly 7.5 percentage points over the built-in default on an internal coding benchmark. The gain has a price elsewhere, because the block reduces accuracy on lookup-heavy work.